Before letting an agent report on builds, a release manager wants to see what it actually looks at. She has been opening pull requests and commits by hand to judge whether a project's checks are healthy, and she wonders whether an agent does something comparable.

The Claude Cookbook's Observability Agent notebook (September 12, 2025) gives a recorded example. Using the GitHub MCP server (MCP, the Model Context Protocol, is an open-source standard for AI-tool integrations) and the cookbook's Python `send_query` helper, the agent was asked "What's the current CI status for facebook/react?". It called `mcp__github__list_pull_requests` and `mcp__github__list_commits` first, then `mcp__github__pull_request_read` three times and `mcp__github__get_commit` once. The helper prints this activity as it happens, so she can watch each tool call in her own runs. That list records one run of one question.